Midway through a long refactor, Farah switches models in Claude Code and wants to turn reasoning up at the same moment. She is also unsure when the change takes hold, since Claude is still busy with her last request.

The `/model` picker does both jobs. While she selects a model, the left and right arrow keys adjust the slider for effort, the setting that trades token spend against capability.

The new level starts with her next message at the latest. Until then, Claude can keep working at the old level, even on the new model.

Her pick can also be outranked. While a higher-priority source applies, such as the `CLAUDE_CODE_EFFORT_LEVEL` environment variable, Claude works at that source's level instead, so Farah should check for that variable if her choice has no effect.